**Q: Session paused with `budget_reached`, and raising the cap gets rejected. Its usage now includes a model with no list price. How do I get it moving?**

Remove the budget. A Claude Managed Agents (beta) session budget is measured against list cost, the session's consumption at public list rates. Once usage includes a model with no list price, the budget can't measure spend anymore. The session can then pause with a `stop_reason` of `budget_reached`, and changing the budget is rejected.

In the Python SDK:

```python
unbudgeted_session = client.beta.sessions.update(session.id, budget=None)
print(unbudgeted_session.budget)  # None
```

The work the budget paused resumes after this update. Removal is one-way for a session, so this one can't be given a new budget afterward.